Up to 60 months is how long commission can continue on a customer's later payments, so an affiliate may earn on more than the initial sale. The figure is a maximum. It comes from the Claude marketplace listing for Hermoso Creators & Affiliates, a plugin for influencer marketing, UGC campaigns and affiliate programs, and it applies to Hermoso affiliate programs.